**Where the binary lands after building the Claude CLI from source**

If a shell cannot find Anthropic's CLI after an install from source, check whether `PATH` includes `$(go env GOPATH)/bin`, because that is the directory the Go toolchain puts the binary in. This line appends it:

```bash
export PATH="$PATH:$(go env GOPATH)/bin"
```

The install itself needs Go at version 1.26.11 or newer. It is done with `go install`, and the program it produces is `ant`:

```bash
go install github.com/anthropics/anthropic-cli/v2/cmd/ant@latest
```